**Q: I thought files could only be given to a Managed Agents session at creation. My user just sent a second spreadsheet mid-conversation. Must I start a new session in Ruby?**

You can keep the session you have. The Anthropic Ruby SDK attaches another file to an open Managed Agents session through `client.beta.sessions.resources.add`. Upload the file, then add it by ID:

```ruby
require "pathname"

file = client.beta.files.upload(file: Pathname("data.csv"))
resource = client.beta.sessions.resources.add(
  session.id,
  type: "file",
  file_id: file.id
)
puts resource.id # "sesrsc_01ABC..."
```

The session ID comes first as a positional argument, followed by the `type` and `file_id` keywords. What comes back is a session resource, the record of the attachment, and it has an ID of its own that begins with `sesrsc_`. That resource ID is the one to use if you later detach the file.